**Java MCP SDK 0.17.0 and Claude Code's elicitation declaration**

Java MCP SDK 0.17.0, and the versions before it, can cause trouble when Claude Code connects. A server built on one of those releases can refuse an elicitation capability declaration that has `form` and `url` in it. Elicitation is the MCP feature that lets a server request input from the user mid-task, and Claude Code announces support for both of its modes by declaring `elicitation: {form: {}, url: {}}` on certain connections. Claude Code's documentation handles this case under the heading "MCP server rejected the elicitation capability".